One Anthropic-provided client tool can't be deferred for tool search, made strict, limited to certain callers, given example inputs or switched to fine-grained input streaming. The Claude API answers with a 400 error if its definition carries `defer_loading`, `strict`, `allowed_callers`, `input_examples` or `eager_input_streaming`. A prompt-cache breakpoint through `cache_control` is the only one of the six optional tool definition properties it allows. That tool is the wait tool, `wait_20261101`, which belongs to async tools.